**`tool_addition` by reference**

A `tool_addition` block holding a `tool_reference` adds a named tool during a Claude API conversation. It is part of the mid-conversation tool changes beta, enabled by `inline-tools-2026-09-15` or `mid-conversation-tool-changes-2026-07-01` on models such as Claude Opus 5.6 (not Claude Sonnet 5). Append this Python message to `messages[]`:

```python
{"role": "system", "content": [
    {"type": "tool_addition", "tool": {"type": "tool_reference", "name": "get_forecast"}},
]}
```

The referenced tool must already be declared in `tools[]`, with `"defer_loading": True` if it starts hidden.